When "Last" and "Name" sit next to each other as separate text elements in a non-fillable PDF, Anthropic's pdf skill has Claude treat them as one label group. Labels with similar `top` values are taken to be in the same row, and checkbox coordinates are taken as they stand in form_structure.json. An entry area begins after its label finishes:

```
x0 = label.x1 + gap
```

Identifying these label groups, rows, field columns and checkboxes is step A.1, "Analyze the Structure", of Approach A (Structure-Based Coordinates) in the FORMS.md file of anthropics/skills.